Another state privacy law has landed in Priya's inbox, and the in-house lawyer dreads rereading dozens of pages that look a lot like rules her team has already dealt with. She wants to know only what is different.

The reg-gap-analysis skill in the privacy-legal plugin, from Anthropic's claude-for-legal repository, takes the same view. The skill says that many "new" state privacy laws are 90% CCPA (the California Consumer Privacy Act) with tweaks. For that reason its scoping step asks "What's actually new?" and tells Claude to identify the delta, meaning the difference from what the company already complies with, rather than analyzing the full text.

The baseline for that delta comes from the plugin's configuration, whose `## Regulatory footprint` section records what already applies to the company. Priya's review then centers on the tweaks.